**Q: Claude API errors worth retrying. Which?**

Three of them. A 429 `rate_limit_error` means too many requests and can be retried, unless a monthly spend cap caused it. A 500 `api_error` signals an Anthropic service issue and is retryable. A 529 `overloaded_error` says the API is temporarily overloaded, and it is retryable too.

Watch for 529 if your code lists status codes by hand, since it is a separate code from 500 with its own error type. The spend-cap exception means that a check on status 429 alone is too broad. The codes 400, 401, 402, 403, 404 and 413 are not retryable.